**Describing an MCP server for a Terraform-managed agent**

Connecting a Claude Managed Agents agent to an MCP server takes two pieces of information in the Anthropic Terraform provider: an endpoint URL, which the schema marks Sensitive, and a unique server name of 1-255 characters. An `mcp_toolset` configuration in the agent's `tools` uses that name to point at the server, and unreferenced servers are rejected. The schema lists the two as optional attributes called `url` and `name`. They live in a required block, itself named `url`, in every `mcp_servers` entry of `anthropic_beta_agent`.

```terraform
mcp_servers = [{
  url = {
    name = "tickets"
    url  = var.tickets_endpoint
  }
}]
```